**Which permission lets Claude read calendars, Teams and people**

To find a colleague, for instance before starting a chat, Claude's Microsoft 365 connector relies on People.Read, while basic profiles of everyone in the organization come through User.ReadBasic.All. Looking at the user's events takes Calendars.Read, and viewing calendars others have shared takes Calendars.Read.Shared. Teams chats are covered by four permissions: Chat.Read, Chat.ReadBasic, ChatMember.Read and ChatMessage.Read. Teams channels are covered by three: Team.ReadBasic.All, Channel.ReadBasic.All and ChannelMessage.Read.All. All are delegated, so Claude sees only what the signed-in user may view.